`/setup-claude` starts a guided setup for Claude Cowork. The user types it in a new conversation and presses enter:

```
/setup-claude
```

Claude then leads the setup within the conversation. The user picks a role, installs a plugin matched to that role (a package of skills, connectors, and slash commands), and connects the tools the plugin uses. Those tools include Slack, Google Workspace or Microsoft 365, and whichever other systems the role relies on.